Three colleagues message Kwame in one morning asking for "a quick call" to be shown Claude Code. Two have not opened it yet, and one has tried and cannot get past a problem. Accepting all three would eat his afternoon.

The Claude Code champion kit treats pairing and walkthroughs as optional for a champion, the engineer helping a team adopt the tool, and budgets 0–30 minutes per week for them. That time should be reserved for colleagues who are genuinely blocked, and the champion should offer the Quickstart link before scheduling anything. Kwame therefore sends the Quickstart link to all three first. He books a session only with someone who remains genuinely blocked, which here is most likely the colleague who has already tried and got stuck.